# Questions from Claude Enterprise admins about List Spend Limits

List Spend Limits is the Claude API endpoint `GET /v1/organizations/spend_limits`. It is in beta and requires `spend-limit-reads-2026-09-26` in the `anthropic-beta` header.

**Why isn't the limit I just created at the top?**
A Claude Enterprise organization's limits are grouped by scope type. `organization` comes first, followed by `seat_tier`, `rbac_group`, `organization_service` and finally `user`. Limits of the same type follow a fixed order, and that order is not the order of creation.

**A member's limit was raised automatically and never went back down. What happened?**
An automatic raise, shown in the read-only `auto_raise` field, starts when a member's spend-limit increase request is approved automatically. Anthropic reverts it some time after `expires_at`. If someone sets that per-user limit to a different amount before the revert, by API or in claude.ai, the raise is over permanently: `auto_raise` becomes `null` and no revert takes place.

**Can I restore the revert by setting the raised amount again?**
No. Once a different amount has ended the raise, a later write of the raised amount does not reinstate it. A new raise can begin on the same limit through a later period's automatic approval.

**Does saving the same amount make a raise permanent?**
It does not. Setting the same amount leaves the raise as it is, and the limit still reverts.

**Which errors should my client handle?**
Besides the general HTTP errors, the endpoint can return `organization_type_not_supported` with HTTP status 400. The code appears in the response body under `error.details.error_code`.